Jonas, a freelance designer, spent an afternoon hand-tuning the markup of a client's email in Poptin. Now the client asks to see a ready-made layout instead, or perhaps one the team stored earlier. Jonas wants to look through the options and attach one, but he is afraid that his edits will vanish.

The Email Campaigns - Automations.app plugin, listed on the Claude marketplace, includes a skill named `apply-poptin-email-template` for this case. It finds, previews and attaches an email template to a campaign. The template can come from the Poptin gallery or be a saved one, so both of the client's ideas are covered.

The skill's description carries the condition Jonas cares about: the template is attached "without discarding edited HTML". The preview step also lets him look at a candidate. Poptin must be connected separately, since the plugin is instruction-only.